A CTO and a VP of Sales can hear one unchanged brand voice very differently. Tone flexes handle this gap: the brand's personality holds steady while its tone, measured in formality, energy and technical depth, adapts to the context. Failing to account for who is reading is called "ignoring the audience", one of the enforcement mistakes set out by the brand-voice-enforcement skill in Brand Voice, the Claude Cowork plugin from Tribe AI.